**Proving a Google Cloud setup works with one Python call**

One request from Python shows whether a setup for Claude Models on Google Cloud (Anthropic managed) works end to end. Send a greeting to `claude-opus-5-5`, print the returned message, and look in its `content` for the reply. The script holds no credential code, because the SDK client finds the Google credentials on its own. That client is `AnthropicGoogleCloud`, and it needs the project ID and workspace ID environment variables set in the same terminal.

```python
from anthropic import AnthropicGoogleCloud

client = AnthropicGoogleCloud()
message = client.messages.create(
    model="claude-opus-5-5",
    max_tokens=1024,
    messages=[{"role": "user", "content": "Hello, Claude"}],
)
print(message)
```